Two calls to the Claude API produce the script when a user of a video script tool types "Python functions" as a topic. The reply to the first call is, in this example, an assistant message reading "Educational". With that category in hand, the server makes a second call using its educational prompt template about Python functions, and Claude writes the script content. Classifying first and then generating with the matching template is how a routing workflow operates.